**"Terms of Service Updates" (Claude Help Center article)**

"Terms of Service Updates" is a support article that Anthropic published in the Claude Help Center. It summarized the changes to Anthropic's Consumer Terms of Service that took effect on April 15, 2024. The article grouped those changes under four headings: clarity, the "Provider" definition, software updates, and open source. It covered the key changes only, and Anthropic encouraged readers to go through the updated terms in full.